Monitoring traffic, investigating threats, managing remote rules and giving security recommendations are tasks that the Arcjet plugin for Claude assigns to one of its components. That component works through the Arcjet MCP server and also draws on the Arcjet CLI. The plugin's marketplace listing calls it an Arcjet security analyst and includes it under the name `security-analyst`.